**Claude's secret key** is a field in the connect form of the Claude Tag Stripe connector, and it accepts a Stripe restricted key. The words "secret key" in the label are only the field's name. They do not constrain the key type, so the label is no reason to paste in the Stripe account's full secret key, which should not be used for this connector.